**Go, streaming from Claude. Loop ends, something failed. How do I tell "the API sent an error" from "the network died"?**

Run `stream.Err()` through `errors.As()`. An error event, meaning an error that the Claude API sends inside a stream, surfaces in the Go SDK as a `*anthropic.Error`, so the match succeeds. Any other non-`nil` error means a connection failure, a client timeout, or a connection that dropped in mid-stream.

```go
var apierr *anthropic.Error
if errors.As(stream.Err(), &apierr) {
	// error event from the API: inspect apierr.Type()
} else if stream.Err() != nil {
	// connection failure, client timeout, or mid-stream drop
}
```

Inside the first branch, use `Type()`. A stream's error event carries the stream's 200 status or no status at all, so a comparison against a status such as 429 won't identify it.